`Registered tunnel connection` should appear four times in the `cloudflared` logs once the stack from the MCP tunnels quickstart for Claude Platform (research preview) is healthy. Its counterpart in the `mcp-proxy` logs is `route configured`, which should appear once, for the `echo` route to the sample MCP server. Startup takes the containers a few seconds, so a log command that returns nothing should be run again.

```bash
docker compose logs cloudflared | grep "Registered tunnel connection"
docker compose logs mcp-proxy | grep "route configured"
```